A score measured today cannot be set beside one measured next month, even for an unchanged model, if the eval's dependencies were left unpinned. Comparability over time calls for fixed dependency versions, an environment that is containerised or specified in some other way, and a version label on the task set. The eval-audit-and-sweep skill in Anthropic's "Picking the Right Model" workshop groups these requirements in its Phase 1 audit checklist, `references/audit.md`, as the check "Reproducible over time".